The copilot-kit-ag-ui quickstart, a finance assistant built with Claude Managed Agents and CopilotKit, accepts either of two kinds of credential: an `ANTHROPIC_API_KEY` that is set, or a profile created by `ant auth login`. The account behind them must have the Managed Agents beta. The agent runs on `claude-fable-5`, which adds a requirement at the org level: 30-day data retention. That model is not available under zero data retention.